Nested request parameters in the Anthropic Python SDK are TypedDicts, the dictionary type from Python's `typing` module that declares its keys and value types. Responses from the Claude API come back as Pydantic models, which include helpers for tasks such as serializing back into JSON. Because both directions are typed, an editor can offer auto-complete and show documentation. The VS Code setting `python.analysis.typeCheckingMode`, when set to `basic`, displays type errors so that bugs surface earlier.